**Q: Quick sanity check on balance sheet layout in Anthropic's finance plugin. Most liquid assets go first, yes? And where's the line between current and non-current?**

Yes on the ordering. The balance sheet reference (ASC 210 / IAS 1) in the plugin's financial-statements skill says to present assets in order of liquidity, most liquid first, and calls this standard US practice. Its reference format begins with cash and cash equivalents. The skill also says to distinguish between current and non-current assets and liabilities. Current means expected to be realized, consumed or settled within 12 months, or within the operating cycle if that cycle is longer than 12 months.